**I'm new to running our nonprofit's Claude account. Do I really need to mention the feedback buttons in our AI policy? It seems like a tiny detail.**

Mention them. Claude Academy's tutorial on nonprofit AI use policies says the section on how Claude handles your data should state whether feedback is on or off. It takes one sentence. The example wording is:

> The feedback buttons are [on/off]; [if on: don't submit feedback on conversations that contain client or donor details].

If your organization has the buttons off, say so and delete the second half. If they're on, keep the instruction, so staff know not to send feedback on any conversation that includes client or donor details.